Request code that targets Microsoft Foundry changes where a Claude cost audit gets its numbers, and the same holds for Amazon Bedrock and Vertex AI. The dependable sources are the `usage` objects that the application has logged and the billing view of the platform itself. Organization reports replace them only when the traffic turns out to appear in an organization for which a reporting credential is at hand. The reason for the caution is that the Usage and Cost Analytics API's documentation page leaves these three platforms unlisted.